In one session Claude opened a pull request without fuss, and in another from the same image it had no GitHub command available. A release engineer at a media company wants to know why two sessions differ.

Both ran in a Claude Code self-hosted environment (public beta on Team and Enterprise plans), on runners that use Anthropic-managed git and have no GitHub CLI installed. In that setup, Claude Code v2.1.287 or later can provide a built-in `gh` that supports `gh api`. Anthropic decides for each session whether Anthropic-managed git serves that session's `gh`, so results can vary.

The runner's log shows the decision. The engineer finds the `[runner:session] governed git ACTIVE` line for the session and checks for `gh_path_shim=true`, which appears when `gh` is served. When Anthropic doesn't serve it, the session has no `gh`.